**Q: Can my C++ Zoom bot just start raw recording the moment it sends the join request?**

Not in the pattern from the Zoom plugin's meeting-bots guide. Its Meeting SDK code waits in `onMeetingStatusChanged` until the status is `MEETING_STATUS_INMEETING`, obtains the recording controller, confirms permission with `CanStartRawRecording()`, and only then starts:

```cpp
void onMeetingStatusChanged(MeetingStatus status, int iResult) {
    if (status != MEETING_STATUS_INMEETING) return;

    auto* recordCtrl = m_meetingService->GetMeetingRecordingController();
    if (!recordCtrl) {
        throw std::runtime_error("recording_controller_unavailable");
    }
    if (recordCtrl->CanStartRawRecording() != SDKERR_SUCCESS) {
        throw std::runtime_error("raw_recording_not_permitted");
    }
    SDKError err = recordCtrl->StartRawRecording();
    if (err != SDKERR_SUCCESS) {
        throw std::runtime_error("start_raw_recording_failed");
    }
    // audio and video subscriptions follow
}
```

It throws a distinct error for each of three failures: a missing controller, recording that is not permitted, and a failed start.